"Cannot find symbol" fills the build log of an internal onboarding bot. Its author pasted in the lines that point the agent at GitHub's tool server, left out the imports, and has been guessing at package names since.

Both classes for MCP integration in Claude Managed Agents, a beta part of the Anthropic Java SDK, come from one package, `com.anthropic.models.beta.agents`. An MCP server is an outside server that offers tools to the agent. `BetaManagedAgentsUrlMcpServerParams` describes it with the builder fields `name` and `url`. `BetaManagedAgentsMcpToolsetParams` adds its toolset with the builder field `mcpServerName`.

```java
import com.anthropic.models.beta.agents.BetaManagedAgentsMcpToolsetParams;
import com.anthropic.models.beta.agents.BetaManagedAgentsUrlMcpServerParams;

var server = BetaManagedAgentsUrlMcpServerParams.builder()
    .name("github")
    .url("https://api.githubcopilot.com/mcp/")
    .build();
var toolset = BetaManagedAgentsMcpToolsetParams.builder()
    .mcpServerName("github")
    .build();
```

On `AgentCreateParams.builder()`, the first object is passed to `addMcpServer` and the second to `addTool`. The server declaration holds no credentials, which belong in a vault attached to the session.